**Linking or embedding an MCP icon image**

A Model Context Protocol (MCP) server can either link to an icon image by URL or embed the image as base64-encoded data in a data URI. The format allows HTTP as well as HTTPS URLs, but under the 2026-07-28 specification whoever consumes the icon must check for security that the URI is HTTPS or `data:`. Both forms go in the same place: `src`, the one field that every `Icon` object requires.